Checking restaurant opening hours is dull work for a food-delivery directory's research agent, except that an occasional lookup wanders and costs many times the usual amount. Handing these lookups to cheaper workers under a stronger Claude model looks promising.

Routine work with a long cost tail is one of only two cases where Anthropic saw an orchestrator win. It can be built with multiagent orchestration in Claude Managed Agents, where the orchestrator and each subagent have their own model.

The evidence has a limit. It comes from an easy slice of BrowseComp on earlier models, and it covers only problems that the delegated configuration answered correctly in every run. Problems it sometimes missed were not counted. Measure this case first on the directory's own lookups, scoring accuracy as well as cost, before moving traffic to it.